**Why the model never sees the checkout URL**

The checkout address in Anthropic's Claude Commerce Agents travels from the backend, which returns it, to the host, which renders it, without passing through the model. That address may be the business's own checkout route or a hosted checkout URL from its platform; on a marketplace, each seller has one. Customers reach it through the shopping agent's checkout card, the point where checkout is handed off.